Reading an Anthropic OpenTelemetry destination in Terraform answers several questions at once. Its identity comes from `id` and `display_name` (null if no name was given). Its timing comes from `created_at` and `updated_at`. The delivery target is in `endpoint_url` and `header_names`. Whether it receives deliveries is in `state`, and recent results are in `delivery_health`. Trace settings are in `traces`, and coverage is in `workspaces`. All ten are read-only attributes of the Anthropic provider's `anthropic_beta_telemetry_destination` data source.